Months of prompt tuning went into the model that runs a museum's exhibit-label writer, and the developer won't swap it yet. He does want the newest model weighing in when the main one asks for guidance, and his admin page prints that guidance for curators.

The advisor tool, which is in beta, allows this split: an executor model does the task and consults an advisor model. Every executor model accepts `claude-fable-5-2` as its advisor, so he can keep the current executor and set only the `model` in the advisor tool definition to `claude-fable-5-2`. Because that is an edit to `tools`, it belongs in new conversations.

The admin page needs a second look. A Claude Fable 5.2 advisor returns its advice encrypted, which affects any code that reads the advice text. He should review the advisor tool's result variants before shipping the change.